**The second job of `unsupported_request_behavior`**

`unsupported_request_behavior`, an option given when creating the SDK thread helper for message threads (beta), affects more than `thread_unsupported_request` errors. Set to `continue_unthreaded`, it also governs what follows a replay, meaning a resend of the full conversation in a new create request. If the first continue request after that replay returns `thread_not_found` again, the API might be unable to store the conversation, and the helper stops sending `thread`. A helper created without the setting keeps replaying on each turn.